A deal team lead has notes on fourteen companies that might acquire her client, a building-materials distributor. Each analyst described the candidates differently, and she cannot compare them side by side.

The buyer-list skill in the Investment Banking plugin of Anthropic's anthropics/financial-services repository assesses every strategic buyer in one table with the same eight columns: Buyer, Sector, Revenue, Strategic Fit, Financial Capacity, M&A Track Record, Likelihood and Priority. Three of the columns use set scales. Strategic Fit is rated High/Med/Low, M&A Track Record is rated Active/Moderate/None, and Priority is marked A/B/C. The template looks like this:

```
| Buyer | Sector | Revenue | Strategic Fit | Financial Capacity | M&A Track Record | Likelihood | Priority |
|---|---|---|---|---|---|---|---|
| | | | High/Med/Low | | Active/Moderate/None | | A/B/C |
```

Each of her fourteen companies would take one row.